**Forcing a tool selection or leaving it to Claude**

An application that gives Claude tools can either force the tool selection or let it happen automatically. Both behaviors are controlled through a single parameter, named `tool_choice`. A developer deciding between forced and auto selection can find the topic covered in the Claude Cookbook, where a recipe from May 2024 carries the title "Tool choice".